Full user funnels, retention metrics and tracking of daily and monthly active users were set up by Claude for a founder who needed analytics, which went further than integrating Amplitude's basic SDK. For content, the same founder had Claude writing blog posts and helping to make TikToks. Anthropic reported this work on May 1, 2026, in its profile of Kostiantyn Vlasenko and his stress management app Respiro.